A research desk manager wrote a reusable package for Claude on formatting earnings notes. Its header says only "notes helper," and the explanation of when to use it sits several paragraphs down. He wants to know where that explanation belongs.

The skill-creator skill in Anthropic's financial-services repository points him to the top of the file. Each skill has a `SKILL.md` file that begins with YAML frontmatter, and the guide says the `name` and `description` fields there are the only fields Claude reads to determine when the skill gets used. The Markdown body below loads only after the skill triggers, so guidance about when to use it does no good there. The guide calls it very important to be clear and comprehensive about what the skill is and when it should be used. He should move that explanation into `description`.